Two esports squads under the same owner will meet in a tournament, and each keeps its strategy documents in a Claude coaching tool. The organization runs Claude Models on Google Cloud (Anthropic managed). Its engineer created one workspace per squad inside a single Google Cloud project and expected that to wall the playbooks off from each other.

On this platform it does not. Access to workspaces is controlled by the cloud provider's IAM, and an IAM role applies to every workspace in the Google Cloud project. Workspaces in one project therefore place no limit on who can read, use, or manage their resources, and that includes files uploaded with the Files API.

A workspace per tenant is the usual way to isolate Files API files, but on Google Cloud (Anthropic managed) the engineer needs to review how access works on cloud platforms before counting on workspaces for separation.